At the end of each tournament, an esports league bundles its files into an archive. The Java archiver hands out an open stream for each entry, not a path, and one entry has to come from Claude Platform. The developer's first draft saves the download to disk only to read it back.

The Anthropic Java SDK allows a direct route. `client.files().download(params)` returns a binary `com.anthropic.core.http.HttpResponse`, and `response.body().transferTo(...)` writes its content to any `OutputStream`. This version targets a stream opened on a file:

```java
try (HttpResponse response = client.files().download(params)) {
    response.body().transferTo(Files.newOutputStream(Paths.get(path)));
} catch (Exception e) {
    throw new RuntimeException(e);
}
```

In this code, `params` is the download's params object and `path` is the destination. For the archive, the developer replaces `Files.newOutputStream(Paths.get(path))` with the entry's own stream and keeps the try-with-resources block around the response.